Tomás maintains a Java tutoring app that is pinned to an SDK release from mid-July 2026. His product manager wants to compare three newer Claude models, and Tomás needs to know which upgrade covers them.

The Anthropic Java SDK added them in two releases. Version 2.52.0 (2026-07-24) added the `claude-opus-5` model. Version 2.60.0 (2026-09-01) added support for `claude-fable-5-1` and `claude-mythos-5-1`.

If the comparison involves only `claude-opus-5`, moving to 2.52.0 is enough. To have SDK support for all three, he moves to 2.60.0 or later. That longer jump crosses 2.59.0 (2026-08-27), which changed the shapes and class names in `client.beta().files()` and `client.beta().skills()`, so any code of his that uses those beta services needs a review during the upgrade.